Enterprise Frontier Safeguards (EFS) moves the review of safety findings from Anthropic to the customer. In any workspace that uses EFS, Anthropic Human Review is always off, meaning that Anthropic's small team of approved reviewers does not review what automated safety monitoring finds there. The organization's own team gets a Safety Case to review instead.